**I'm writing a small wrapper around the Claude API call that re-enables a disabled key. What inputs does my function need to accept?**

One path parameter covers it. The Enable API Key endpoint, `POST /v1/organizations/api_keys/{api_key_id}/enable`, takes `api_key_id`, a string holding the ID of the API key you want turned back on. An example of such an ID is `apikey_01BcDeFgHjKmNpQrStUvWxYz`.

The endpoint also accepts the `anthropic-version` header, which is an optional string, so your wrapper can expose it as an optional argument. A sample value is `anthropic-version: 2026-10-21`.

Callers of your wrapper should know which IDs won't work: archived and expired keys can't be turned back on, and a disabled Admin API key can be re-enabled only in the Console.